**Q: We're tuning spend against answer quality in our Claude API calls from Java. I remember effort as low, medium and high. Is that the full range, and how does it fit with thinking?**

There are five levels. The Java SDK's `OutputConfig.Effort` offers `LOW`, `MEDIUM`, `HIGH`, `XHIGH` and `MAX`. For control over cost versus quality, combine an effort level with adaptive thinking, the mode recommended for Claude 4.6+ models, in which Claude decides when and how much to think.

```java
MessageCreateParams params = MessageCreateParams.builder()
    .model("claude-opus-5-6")
    .maxTokens(16000L)
    .thinking(ThinkingConfigAdaptive.builder().build())
    .outputConfig(OutputConfig.builder()
        .effort(OutputConfig.Effort.LOW)
        .build())
    .addUserMessage("What is 27 * 453?")
    .build();
```

All three types are in `com.anthropic.models.messages`.